**Input and effect of Remove Slack Channel**

Given a channel's `slch_` ID, the Remove Slack Channel endpoint deletes data that Claude Tag holds for that channel, including settings, sessions, and memory. An organization owner who removes the channel in claude.ai performs the same removal. Slack itself is untouched: the channel is not deleted, archived, or changed, and neither is any message in it. The endpoint belongs to the Claude Tag API, a beta open to Claude Enterprise organizations only, and its deletion can't be undone.